A sales operations lead learns that her spreadsheet skill passed some checks and missed one. A score alone does not help her, because she wants to know which check failed and for what reason.

The skill-creator plugin in Anthropic's anthropics/claude-plugins-official repository answers this in `grading.json`, the grader agent's output. Each item in its `expectations` array is a graded expectation with `text`, a boolean `passed` and `evidence`. She looks for the item where `passed` is false and reads its evidence, as in this sample from the schema:

```json
{
  "text": "The spreadsheet has a SUM formula in cell B10",
  "passed": false,
  "evidence": "No spreadsheet was created. The output was a text file."
}
```

The overall score sits in the `summary` object, which holds the aggregate counts `passed`, `failed`, `total` and `pass_rate`:

```json
"summary": {
  "passed": 2,
  "failed": 1,
  "total": 3,
  "pass_rate": 0.67
}
```